A trip planning agent reasons, calls tools, and then receives an ordinary typed reply from the traveler. The developer remembers such replies wiping out cached history, and asks whether that applies now that the agent runs on Claude Sonnet 5.6.

In prompt caching, this case is a non-tool result passed to a request with thinking, and the outcome depends on the model. Thinking blocks, which hold Claude's reasoning, are preserved by default on Claude Opus 4.5 and later Opus models, Claude Sonnet 4.6 and later Sonnet models, Claude Haiku 5.5, and every Claude Fable and Claude Mythos model. The cache remains valid on those, Claude Sonnet 5.6 included. On other models, all previously cached thinking blocks are stripped from context, and messages following them are removed from the cache. The tools and system caches stay valid either way.